Dynamic filtering is a feature of the Claude API's web search and web fetch tools. With it, Claude writes and executes code that filters search results before they reach the context window. The benefits are better accuracy and better token efficiency. It applies to `web_search_20260209`, `web_fetch_20260209` and later versions, on Claude 4.6 and later models, Fable and Mythos included.